Every Friday, lab manager Sunita repeats the same chore on her computer: she runs a small script over the week's instrument readings, builds a summary file and moves on to the next batch. Chatting with Claude gets her advice on the steps, yet she still performs each one herself.

Cowork is the Claude feature for handing over work like this. It is a desktop agent mode, in which Claude acts on tasks: it creates files, runs code, and automates workflows. Sunita's Friday routine involves all three.

Two things come first. In a Claude Enterprise organization, administrators enable and configure Cowork mode, so Sunita should check with hers that it is enabled. Anthropic also publishes guidance on using Cowork safely, with safety guidelines and sandboxing details, which she should read along with the getting-started guide.